Product descriptions with SEO in Ukrainian and Russian, a catalog audit, sales reports and price list import are all among the tasks named in the listing of one Claude marketplace plugin for Horoshop (Хорошоп) stores. The same listing adds orders, order statuses, payments and tracking numbers (ТТН), together with products, prices, discounts, sales and stock. That plugin is Store Manager for Horoshop by MakeBox, which carries out this work from chat.